Halfway through connecting her company's Google Cloud key to a Claude-based invoice reader, a developer gets a chat message containing a service account address and a note to grant it access. She wonders whether to paste it in.

She should not use it. For customer-managed encryption keys (CMEK) with Google Cloud KMS, Anthropic's service account, the identity that receives access to the key, is this one:

```text
anthropic-cmek-client-us@gcp-anthropic-cmek-clients.iam.gserviceaccount.com
```

Only this address is to be used, and never one sent by email or chat.

In the Google Cloud console she enters it in the **New principals** field of the **Grant access** dialog. With the gcloud CLI it goes in the member flag, after a `serviceAccount:` prefix:

```bash
--member="serviceAccount:anthropic-cmek-client-us@gcp-anthropic-cmek-clients.iam.gserviceaccount.com"
```